**Q:** Could I list both `X-Token` and `x-token` in one Claude Tag `bearer` credential? I also need `Proxy-Authorization` for a gateway.

**A:** Neither is allowed. The Claude Tag API, in beta for Claude Enterprise organizations only, ignores case in header names, so `X-Token` and `x-token` count as one name, and a `bearer` credential can't repeat a name. `Proxy-Authorization` is out because every header beginning with `Proxy-` is off limits.

Eight other names are blocked as well: `Connection`, `Content-Length`, `Host`, `Keep-Alive`, `TE`, `Trailer`, `Transfer-Encoding` and `Upgrade`. Since case is ignored, writing one of them in lowercase doesn't get around the rule.